# Meeting minutes: Enterprise Frontier Safeguards planning session

**Purpose.** Agree on a plan for Enterprise Frontier Safeguards (EFS), in beta on Claude Platform, before any setup starts. The chair noted that some choices can't be undone and set the agenda as workspaces, protected health information (PHI), reversible steps and their side effects, bucket location and cost, and people.

**Item 1: workspaces.** A developer asked whether EFS could be enabled for one model only. It can't. In a workspace with EFS on, all requests to all models are covered. The group agreed that traffic meant to stay outside EFS will use a separate workspace, and recorded that the Default Workspace can't use EFS.

**Item 2: bucket location.** The group chose Amazon S3 for its storage bucket. From the supported AWS regions it selected `us-east-1`, the one Anthropic recommends. The cloud admin reported that the company's AWS organization blocks outside accounts with resource control policies (RCPs), so an exception for Anthropic's AWS account is needed and should be requested early.

**Item 3: people.** The cloud admin will run the setup file from the Claude Console, which creates the bucket and a key and gives Anthropic access. (A setup file exists for Google Cloud Storage as well.) The Organization Admin will connect the bucket in the Claude Console and turn on EFS workspace by workspace.

**Deferred.** Keeping PHI out of EFS, reversibility and cost move to the next session. Setup waits until they are closed.

**Actions.**

- Cloud admin: request the RCP exception.
- Organization Admin: list the workspaces that will use EFS.